**Comparison: three data components in the Domino Data Lab plugin for Claude**

The Domino Data Lab plugin, listed in the Claude marketplace, has three components with similar names that all concern data. They differ in which part of data work they address.

| Component | Subject | Topics include |
|---|---|---|
| `domino-data-connectivity` | Connecting Domino workloads to external data sources | AWS S3 via the Mountpoint CSI driver, credential propagation with AWS IRSA and Azure Entra ID, External Data Volumes |
| `domino-data-sdk` | Programmatic data access in Domino through the domino-data Python SDK (`dominodatalab-data`) | `DataSourceClient`, `DatasetClient`, TrainingSets |
| `domino-datasets` | Working with Domino Datasets | Dataset creation, snapshots, sharing across projects, mounting paths |

The first component looks outward from Domino. A question about reaching an S3 location from a workload, or about passing credentials along with AWS IRSA or Azure Entra ID, belongs to `domino-data-connectivity`.

The second is about Python code. Within the SDK, `DataSourceClient` serves SQL queries and object storage, while `DatasetClient` serves dataset files.

The third is about a storage feature. The plugin's listing describes Domino Datasets as high-performance, versioned filesystem storage. Snapshots provide the versioning, datasets can be shared across projects, and the mounting path named in the listing is `/domino/datasets/`.

Datasets therefore appear in two places: `domino-datasets` covers creating, versioning, sharing and mounting them, and `domino-data-sdk` covers reaching their files from Python with `DatasetClient`.